Before a workshop on extending Claude Code, a bootcamp instructor named Kwame wants one short reading on how plugins are arranged, and he needs its length and contents to plan the hour.

The core file of the plugin-structure skill suits that. The skill is part of the plugin-dev toolkit in anthropics/claude-plugins-official, and its main file, SKILL.md, is 1,619 words long according to the skill's README. It covers nine topics:

- a directory structure overview
- plugin manifest (`plugin.json`) fields
- component organization patterns
- `${CLAUDE_PLUGIN_ROOT}` usage, the variable for portable path references
- file naming conventions
- the auto-discovery mechanism
- best practices
- common patterns
- troubleshooting

SKILL.md holds the core concepts and workflows, while the deeper material lives in the skill's separate reference and example files. Kwame can assign SKILL.md alone and keep the rest as follow-up reading.